To choose a model for translating board-game rulebooks, a publisher's developer writes a Ruby harness that sends identical requests to Claude Opus 5 and Claude Sonnet 5.6. Only the model name changes between runs, so the comparison seems even.

One setting differs without appearing in the code. Effort, set through `output_config.effort` in a Claude API request, controls how deeply the model thinks, and its default depends on the model:

| Model | Default effort |
|---|---|
| Claude Opus 5 | `high` |
| Claude Opus 5.5 | `medium` |
| Claude Opus 5.6 | `medium` |
| Claude Sonnet 5.6 | `medium` |

A harness that never sets effort is therefore comparing Claude Opus 5 at `high` with Claude Sonnet 5.6 at `medium`. Setting `output_config.effort` explicitly to the same value in both requests removes that difference. Turning thinking off is not an alternative way to level the test, because Claude Sonnet 5.6 returns a 400 for `thinking: { type: "disabled" }`.